**`ComputerDoubleClickToolUseBlock`**

`ComputerDoubleClickToolUseBlock` is the Claude Messages API object for a double-click call. Its `name` is `"double_click"` and its `toolset_name` is `"computer"`. The `input` is a `ComputerDoubleClickInput`, which double-clicks the left mouse button at a specified (x, y) pixel coordinate. When `coordinate` is omitted, the double-click happens at the current cursor position instead. An input aimed at a specific point looks like this:

```json
{ "coordinate": [400, 250] }
```